**A missing parcel and the build it calls for**

A customer writes that a parcel never arrived. Claude begins with the order history, which reveals delivery to an old address. That finding leads it to the policy articles on wrong addresses, and from there to either a ticket update or a refund that a person approves. Nobody could have listed these steps, or easily predicted their number, beforehand, which makes the task open-ended. Only tasks of this kind, where Claude must select each step using its tools, warrant an agent on Claude Platform.